As a Claude API tool, code execution hands the model a container that is both secure and sandboxed. Inside it, Claude can run Bash and Python, issue system commands, write code, and create or edit files. Typical uses include analyzing data, building visualizations, working through complex calculations and processing files that were uploaded, all inside the API conversation. One limitation concerns data handling: the tool is not eligible for zero data retention (ZDR), and container data is retained for up to 30 days.